**Q: My student just got off the phone with a client, and last week the same client left a voicemail. Can Claude's Legal Clinic plugin keep track of all that, or only emails?**

It handles both. The Legal Clinic plugin's client-comms-log skill logs six kinds of client communication: call, email, text, letter, in-person and voicemail. Each case has its own record, and that record is append-only, meaning new entries are added on top of what is already there. Entries are dated and capture the direction of the communication, the medium, a summary and action items. The phone call and the voicemail would each be logged as a dated entry for that case. The skill also works alongside `/client-letter`, the plugin's skill for routine client correspondence.